**Odd one: my log shows the tag update failed with `503`, yet the project now has the new tag. Is that a bug, and will my queued retry break something?**

It isn't a bug. With the Claude Admin API for project tags (beta), a `POST` request that ends in a `503` error might already have applied its change. The `503` alone doesn't tell you whether the write happened, and in your case it did.

Let the queued retry run. Sending the same request again leaves the same result, whether or not the first attempt took effect, and sending it again is the recommended response to a `503`. A `429` is handled differently: wait for the number of seconds in the `retry-after` header before you resend.